Two values of `thinking.display` expose the progress updates that Claude Fable 5.2 writes between tool calls. Setting `display: "updates"` returns a short summary of each update; it is a beta and needs the `thinking-display-updates-2026-08-18` header. Setting `display: "summarized"` returns the updates together with summarized reasoning. After choosing either one, have the client render the `thinking` blocks that fall between tool calls and contain text.